**The Agent SDK streaming UI pattern**

The streaming UI pattern for the Claude Agent SDK combines two kinds of partial message events in one display: text is written as it arrives, and tools get status indicators such as `[Using Read...]`, followed by a "done" message. It works in Python and TypeScript once partial messages are enabled. The pattern is useful for chat interfaces that need to show progress while an agent works through a multi-step task.